`cdk destroy` may fail to delete the Claude Code Agent stack in Anthropic's archived riv2025-long-horizon-coding-agent-demo repository. The infrastructure README explains that some resources might be retained, namely EFS (the persistent file system) and ECR (the container image repository). These are deleted by hand first, with all ECR images deleted before the repository itself, and then the destroy command is retried. In the commands below, `fs-XXXXX` stands for the file system ID.

```bash
# EFS
aws efs delete-file-system --file-system-id fs-XXXXX

# ECR (delete all images first)
aws ecr delete-repository \
  --repository-name claude-code-dev \
  --force

# Then retry
cdk destroy
```